To read a civil element chart spreadsheet by color, treat red as `gap` and orange as `needs-discovery`. Yellow signals one of two states, `partial` or `disputed`, while white means the element is `supported`. These assignments are the civil-mode color coding that Anthropic's `/claim-chart` skill defines for Excel and Google Sheets output; the skill is found in the litigation-legal plugin of the claude-for-legal GitHub repository.